**Chat and Cowork unified: the 30-day wait for project memory**

**Chat and Cowork unified** lets Claude Desktop move migrated projects to the user's Claude account, beginning soon after the user first opens Claude Enterprise. Where Anthropic has turned on memory migration (the word-for-word copy of memory from the cloud provider setup) and the user's memory setting in Claude Enterprise is on, Claude Desktop 6.6395.0 or later holds the move for up to 30 days until that copy has run. The project's memory, copied notes included, then travels to the account with the project. In a HIPAA-ready organization, it doesn't go to the account.